**Q: Auto-update is off. New `backend-standard` version is out with an extra plugin. Commands?**

Two steps, run in two different places. First, in a shell, update the bundle plugin:

```bash
claude plugin update backend-standard
```

Then, in an open Claude Code session, run:

```
/reload-plugins
```

The reload installs the dependencies that the new bundle version added. A bundle is a plugin whose `dependencies` array lists a set of other plugins, so swap in your own bundle's name if it isn't `backend-standard`. This manual route is for marketplaces that don't auto-update by default when you haven't turned auto-update on for them.